Self-hosted Claude Managed Agents releases 0.18.0 and earlier can require rollback work outside the configuration files. They ignore an environment's own list of hosts, and they ignore changes to what a role may do, so enforce those limits in your firewall or identity provider. They can also stall behind PgBouncer 1.26 or later when it runs in transaction mode, so leave that mode when you return to one of these releases.